**How to move a long-conversation assistant to Claude Fable 5.2 on Amazon Bedrock**

These steps assume a chat service that runs on the first-party Claude API and uses prompt caching, token counting and compaction. They apply equally to Claude Mythos 5.2.

1. **List every feature the service uses.** Code written for Bedrock should depend on a feature only after its availability there has been checked.

2. **Check the endpoint as well as the platform.** Bedrock offers Claude Fable 5.2 and Claude Mythos 5.2 solely on the `bedrock-runtime` endpoint. A "Yes" for Bedrock as a whole therefore does not settle the question for these two models. The documented limits of `bedrock-runtime` say what they lack.

3. **Replace automatic caching.** Automatic prompt caching uses a top-level `cache_control` on the request, and `bedrock-runtime` rejects that with a 400. Remove the top-level field and set explicit cache breakpoints.

4. **Remove the dependency on unlisted compaction options.** Compaction is in beta on Bedrock generally. However, Anthropic's docs list neither model on Bedrock for on-demand compaction, background compaction, keep-tail compaction or the tool runner compaction helper. Plan as though those four are unavailable.

5. **Treat token counting as an open question.** It is GA on Bedrock overall, but for these two models it is unconfirmed, meaning that it was not verified either way. Avoid making it a step that the service cannot run without.

6. **Decide what to do with each gap.** When Bedrock does not support a feature, two routes remain: use the first-party Claude API surface, or solve the problem with a different approach.